**Do extra product photos take over a Seedance video?**

Adding product photos to a video job raises the question of whether they will crowd out the movement of the scene. The QuickDesign skill says they will not: in Seedance 2.0 R2V, the reference-to-video model, such photos work as identity locks for the prop rather than steering the action. It likens the mechanism to the way `audio_urls` keep a voice continuous, only here the thing held steady is visual identity. The skill refers to these photos as product anchors.